**When new pushes aren't being re-reviewed**

A developer comments "@claude review" on a GitHub pull request, receives one review, pushes more commits, and sees no new review start. Automatic reviews on later pushes begin only once someone has commented "@claude review always" on that pull request. This is the expected behavior of Code Review for Claude Code (Team and Enterprise plans) in a repository whose review trigger is set to Manual.